**The error `No conversation found with session ID: <session-id>`**

Claude Code prints `No conversation found with session ID: <session-id>` when `claude --resume <session-id>` matches no stored session. A not-found result can also come from the cross-project search, the stage in which Claude Code looks beyond the current project and its worktrees. That search resolves the ID only when exactly one other project holds a transcript (the session's saved file) with messages for it. A duplicate that was copied by hand therefore produces not-found, and Claude Code doesn't resume an arbitrary copy.